One click takes a user from a claim in a hill-climbing proposal for a Claude-powered app to the exact rep, or repeated run, behind it, provided that `report.html` was built by the full viewer. The analyzer subagent then adds this URL:

```
report.html#tab=transcript&ex=<case_id>&cmp=<vN>&rrep=<k>
```

Without the full viewer the link is left out. Every citation still carries the trace lines quoted word for word and the path `<vN>/traces/<case_id>_rep<k>.json`, which together make up the required evidence.